AI Fluency for Small Businesses, a course from Claude Academy, sets a limit on the role of AI in research: AI accelerates the research but does not replace expertise. The business owner remains the decision-maker throughout. Whatever information the model gathers and synthesizes, the owner applies their own business judgment to it when deciding what to do.